Ingrid builds online shops and gives each local project a friendly name. The current one is `myapp.test`, served from her own machine on port 3000. She allowed that name in Claude Code, but Claude's request came back with `resolved to a loopback address`.

The message comes from the sandbox network proxy, which decides which hosts Claude's shell commands can reach when Bash sandboxing is on. It means that the proxy refused an allowed hostname because the name points to her own computer. Allowing the hostname alone isn't enough in that case.

The fix is to put the hostname's IP address and port beside the hostname in the `sandbox.network.allowedDomains` list. For Ingrid's shop, the list holds both entries:

```json
["myapp.test:3000", "127.0.0.1:3000"]
```